**The SDK left a paused turn alone: what to check**

When the Claude SDK doesn't continue a paused Resumable Messages (beta) turn as expected, look at how the request was sent. Was it part of the Message Batches API, or a token counting call? Did the code set `thread` itself (`Thread` in C# and Go) and bypass the thread helper? Is the fallback middleware in place? The first three cases fall outside automatic resuming, and the middleware doesn't work with automatic resuming either.